The `budget` object for a Claude Managed Agents (beta) session has this shape:

```json
{"type": "limit", "max_list_cost": {"amount": "125", "currency": "USD"}}
```

Its `type` is always `limit`. Inside `max_list_cost`, `amount` is a string of whole US cents, which makes this example a cap of $1.25 on the session's list cost, the total of its consumption at public list rates. For `currency`, `USD` is the only value currently supported.